Renaming and sorting scanned sheet music is all that an orchestra's Claude agent does, yet the developer considers switching on internet lookups "just in case." Claude Managed Agents (beta, `anthropic-beta: managed-agents-2026-04-01`) has two web tools, `web_fetch` and `web_search`, and each should have `enabled` set to true only when the job as described needs the web. Sorting files doesn't, so both stay off. A general-purpose or open-ended job also keeps them off, so "just in case" is no reason to enable them.

The switch is in the `configs` array of the `agent_toolset_20260401` entry, within the agent's `tools` on `POST /v1/agents`:

```json
"configs": [
  { "name": "web_fetch", "enabled": false },
  { "name": "web_search", "enabled": false }
]
```

If the orchestra later defines a job that requires looking up composers online, the entry for the tool that the job needs gets `"enabled": true`. Whoever uses the agent should be told how to switch it on.